The intake form of a construction-bid estimator has a single free-text box labeled "storage details," and contractors fill it in inconsistently. One sent only a project name, and another sent the name of a bucket that it already uses.

For a customer-held bucket under Enterprise Frontier Safeguards (EFS) on Claude Platform, the vendor registers the bucket and needs specific values from the customer. A better form has these fields:

| Field | Amazon S3 | Google Cloud Storage |
|---|---|---|
| Bucket | A new bucket name | A new bucket name |
| Location | The bucket's region | The bucket's region |
| Account | AWS account ID | Google Cloud project number and project ID |

Google Cloud customers supply both the project number and the project ID. The bucket name is a new one in either cloud, because the customer creates the bucket after the vendor registers it.